**Q: One platform has an older NAV than another for the same fund. I take it the alts-brief skill in Claude for Financial Advisors doesn't call that a conflict?**

A: Correct. The skill treats different as-of dates as lag, because alts NAVs are marked on each platform's own schedule and one platform is often a quarter behind another. The fund counts once in every total and flag, using the latest-dated figure. The older figure appears with its platform and date but feeds no total or flag, the stale as-of flag included, and the advisor is not asked to choose.

One limit applies. Lag never explains figures orders of magnitude apart, whatever their dates. Those fall under the Magnitude-Conflict Convention, which names the conflict and excludes the outlier's figures from every table and total.